Good post topics come to a travel photographer at odd moments, long before he has the pictures or the time to write them up. His finished posts are also scattered, and he keeps rebuilding the same weekly format from nothing.

The Buffer plugin for Claude addresses both habits. Buffer is a social media planning and scheduling tool listed in the Claude Marketplace, and it has an Ideas board where ideas can be saved before they become posts. He can ask Claude to save a thought to his Ideas board now and turn it into a post when he is ready. For the clutter and the repetition, he can ask Claude to keep his content organized with reusable templates and with tags. The weekly format can become a template he uses again, and tags can keep the rest of his content in order.